Strict tool use exists on the Claude API to deal with malformed tool arguments. When a tool is defined without strict mode, two kinds of bad input are possible. Claude might send a value of an incompatible type, such as the string `"2"` where the number `2` belongs, or it might omit a field that the schema requires. Either mistake breaks the function being called and causes a runtime error. Adding `strict: true` to the tool definition, on a supported model like `claude-opus-5-6`, makes the parameters type-safe whenever the stop reason is `tool_use`.